# Post-incident review: a bulk provisioning run against the Claude Tag API

**Summary.** A provisioning script set up Slack channels and filled a Claude Tag Bundle through the Claude Tag API (beta, Claude Enterprise organizations only). It wrapped every call in one rule: on any error, resend immediately. The run ended with three kinds of misleading failures.

**Finding 1: invalid input was resent.** A plugins request listed an added entry that wasn't a plugin ID and included a field that the API doesn't know. Each returns `400` with no error code, as does a repository entry in none of the accepted forms. A `400` can also mean that the operation doesn't apply to the channel, workspace, Bundle or organization. The message names what to correct, and the script never read it.

**Finding 2: a `429` was blamed on the wrong limit.** The team assumed that it had exceeded its Claude Tag API rate limits. On setup requests, Slack can also limit the channel lookup and produce the same status. Either way, the script should have waited the seconds given in `retry-after`.

**Finding 3: a success was logged as an error.** Adding a domain entry returned `503`, and the resend returned `domain_already_exists`. That is what happens when the first request was stored, which the `503` doesn't disclose. Credentials behave the same way, with `credential_already_exists`.

**Actions.** The retry rule now depends on the status:

- `429`: wait for `retry-after`, then resend.
- `409` with no error code: read the resource again, and resend if the change is still needed.
- `500` or `503`: resend unchanged with exponential backoff and a cap on attempts.
- Requests that create a Bundle, or that are for its repositories or plugins, are excluded from that unchanged resend.